An accountant at a small cocoa trading firm is asked whether a colleague can generate the deforestation declaration a few times as a trial run, just to see what it looks like.

For the EUDR compliance plugin in the Claude marketplace, which handles work under the EU Deforestation Regulation, the listing gives a reason to be careful with trial runs. It warns that some of the plugin's tools do more than read. Preparing the signed Annex II Due Diligence Statement has two effects beyond producing the document: it spends credits, and it publishes a share link that lasts 7 days. A trial run of that step therefore costs credits and puts a link in place, so the accountant can tell the colleague that the statement step is an action with consequences rather than a preview.